**Q: Is it true the ip-legal cease-desist skill ends its chat triage with fixed wording?**

Yes. The skill in Anthropic's claude-for-legal repository tells Claude to close the in-chat triage of an incoming cease-and-desist letter with this guardrail, verbatim:

> This is a triage memo, not advice. The strength assessment above is a first read based on the letter alone — it does not account for facts you haven't told me, registrations I can't verify, or jurisdictional issues. An attorney evaluates before you respond, decide to ignore, or commit to a path.

For a non-lawyer user, the skill also adds the "find-an-attorney" routing paragraph from send mode, the mode that drafts outgoing letters.